**Can smaller or older Claude models think too?**

*We route traffic across a bunch of Claude models, including Haiku and some 4.x versions. Which of them can use thinking?*

Thinking, where Claude reasons before answering, is supported on these model IDs:

- **Haiku:** `claude-haiku-5-5`, `claude-haiku-4-5-20251001`
- **Sonnet:** `claude-sonnet-5-6`, `claude-sonnet-5-5`, `claude-sonnet-5`, `claude-sonnet-4-6`
- **Opus:** `claude-opus-5-6`, `claude-opus-5-5`, `claude-opus-5`, `claude-opus-4-8`, `claude-opus-4-7`, `claude-opus-4-6`, `claude-opus-4-5-20251101`
- **Fable:** `claude-fable-5-2`, `claude-fable-5-1`, `claude-fable-5`
- **Mythos:** `claude-mythos-5-2`, `claude-mythos-5-1`, `claude-mythos-5`, `claude-mythos-preview`

Your Haiku and 4.x routes can use thinking if their IDs appear above, so compare your routing table with the list.